**Worked Example: Two Requests, Two Architectures with the Claude API**

A developer receives two feature requests and has to pick a structure for each.

**Request A: "Turn each product description into a short summary, then translate the summary."**

The developer can picture the whole flow before writing anything: summarize first, translate second. A known problem with a known sequence calls for a *workflow*, a predefined series of calls to Claude. Choosing it means doing more planning and design at the start than an agent would demand, since both steps must be specified in advance.

**Request B: "Let users ask for whatever help they need with their project files."**

No fixed sequence covers this request. One user may want files compared, and another may want something the team never considered. The developer chooses an *agent*, in which Claude gets a set of basic tools and plans for itself how to use them. Three properties of agents apply here:

- Claude can combine the tools in unexpected ways, so one system completes a wide variety of tasks and users get a more flexible experience.
- Novel situations that weren't anticipated during development can still be handled.
- The agent can ask the user for additional input when it needs more, for example which of two files was meant.

**What Request B costs.** The developer tells the team to expect less predictable behavior and a lower successful task completion rate than a workflow would give. The agent is justified because the tasks can't be listed ahead of time, while Request A has no such gap.